Combining tool use with streaming in the Claude API TypeScript SDK means reading at two levels: one message stream per iteration, and the events within each message stream. The object that supplies those iterations is the beta tool runner, created by `client.beta.messages.toolRunner` with `stream: true`.

```typescript
// getWeather is a tool created with betaZodTool
const runner = client.beta.messages.toolRunner({
  model: "claude-opus-5-6",
  max_tokens: 64000,
  tools: [getWeather],
  messages: [{ role: "user", content: "What's the weather in London?" }],
  stream: true,
});

for await (const messageStream of runner) { // each iteration
  for await (const event of messageStream) { // its events
    console.log(event.type);
  }
}
```